The "Cyber Verification Program Security Requirements" are set out in the Cyber Verification Program Addendum, and the Anthropic Cyber Defender Program Requirements (version 1.0, effective November 16, 2026) make them binding on every Program Offering, whether a Managed Service or a Constrained Offering. The customer must meet the ones that apply to the access tier at which it makes the Program Model available in the offering. It must also meet additional written security requirements that Anthropic provides in connection with any other Program Model.